# Questions from a PingFederate pilot of Claude Desktop on 3P

These questions concern Claude Desktop on 3P with Google Cloud's Agent Platform (formerly Vertex AI), using in-app Workforce Identity sign-in, in which users authenticate with their corporate identity provider (IdP).

**Why does the app ask our IdP for `offline_access`?**
That scope makes the IdP return a refresh token, which the app uses to renew the sign-in silently.

**PingFederate rejects the scope. What can we change?**
A PingFederate public client without the Refresh Token grant type enabled is one case where an IdP rejects `offline_access`. In `inferenceVertexWorkforceOidc`, the key for the OIDC client registered in your IdP, set the `omitOfflineAccess` field to `true`.

**What will users notice afterwards?**
They will see repeated sign-in prompts. With no refresh token, silent refresh is impossible, and each expiry of the IdP's ID token leads to a new prompt, typically about once an hour.

**Test connection shows `Vertex auth cannot be probed from the main process.` Is our IdP setup broken?**
The message does not tell you. Earlier releases show it because their **Test connection** button sends no test request with any credential kind. Later releases do not send one for the **Workforce Identity** credential kind either.

**How do we confirm that the connection works?**
In the in-app configuration window, click **Apply Changes**, followed by **Save & Restart** (use **Relaunch now** if the changes are already saved). Once the app relaunches, click **Sign in with Google Cloud** and complete the sign-in. Then send a message; a reply from Claude is the confirmation.